**Creating and viewing shared work under Claude Enterprise custom roles**

On Claude Enterprise plans, a custom role is a set of permissions that applies to members whose role is set to "Custom." Several of its capabilities decide who can make a piece of work, and they leave colleagues able to open what has been shared with them.

The Artifacts capability covers creating and publishing artifacts from Claude Code and Cowork, along with sharing artifacts inside the organization. A member who lacks it can't create, edit, publish, or share artifacts. That member can still open an artifact that someone shared with them, comment on it, and change its data, up to Contributor access.

Browsing is governed by a second capability, "Organization artifacts in Explore (beta)." It lets a member look through artifacts shared across the organization on Explore, and it requires the Artifacts capability. Without it, an artifact shared by link still opens.

Design, which sits under Artifacts, allows a member to create designs with Claude Design in conversations and in the Artifacts tab. Designs shared with a member who doesn't have Design remain available to open, comment on, and use.

Docs and Slides follow the same pattern for documents and presentations. Docs permits creating docs with Claude Docs, and Slides permits creating slide decks with Claude Slides. Members missing either one can still open the docs or decks that others share with them.

An administrator can therefore grant these creation capabilities to the teams that author material, while the rest of the organization keeps access to what those teams share with them.